**Sample run of `chat_with_claude`: 1,984,135 * 9,343,116**

`chat_with_claude` is the Python function that sends a question to Claude with a calculator tool in the Claude Cookbook recipe "Using a calculator tool with Claude" (April 3, 2024), whose code sets the model to `claude-opus-4-1`. In the recipe's sample output for the call below, Claude dropped the commas and sent the tool input `1984135 * 9343116`. The tool returned `18538003464660`, and Claude answered 18,538,003,464,660.

```python
chat_with_claude("What is the result of 1,984,135 * 9,343,116?")
```